**Q: Our UI shows a "reasoning" panel for every Claude response. It stays blank right after a tool returns data. Did thinking get switched off?**

Thinking is still on. Unless interleaved thinking is enabled, Claude answers a `tool_result` with text alone. That reply belongs to the same tool use cycle, which began with the thinking block attached to the tool request. A new thinking block appears once a `user` turn outside that cycle arrives, such as the person's next question.

Interleaved thinking is the Claude API capability that lets Claude think between tool calls and after tool results. Adaptive thinking requests have it automatically, and with manual extended thinking it depends on the model. Without it, expect the panel to be empty on that turn.